Halfway through drafting a campaign brief, Dele, a copywriter at an advertising agency, finds himself logged out of Claude on both his phone and his desktop. He messages the admin, worried that he has lost his seat.

He hasn't. The agency uses Claude Enterprise, and its admin had called the Admin API's beta sign-out endpoint for his account:

```
POST /v1/organizations/users/{user_id}/sign_out
```

That request, sent with the `admin-user-sign-out-2026-10-08` header, ends a member's sign-in sessions and trusted devices on every browser and device, which explains why both of Dele's screens dropped. It does not remove anyone from the organization. A member signed out this way stays in the organization and can sign in again right away, so Dele only has to log back in to Claude.